Claude Code, Anthropic's command line tool for agentic coding, starts a debugging session from the developer's description of the problem. Anthropic's article "Fix software bugs faster with Claude" (October 28, 2025) lays out what follows once the tool is installed: the developer partners with Claude to analyze the entire codebase, trace problems across multiple files and implement targeted fixes. In the article's words, "Claude Code handles the investigation while you stay focused on building."